**I've inherited 2024-era code that starts Claude's reply with a lone curly brace. Why would anyone do that?**

That is prefilling, which means supplying the opening of Claude's response yourself. Your code prefills this single character:

```
{
```

According to the evaluation set of the Claude Cookbook guide "Retrieval augmented generation" (July 2, 2024), written for the Claude 3 and Claude 3.5 models of that time, prefilling with an opening curly brace makes Claude skip its preamble and output a JSON object directly. The result is more concise and easier for programs to parse. Keep in mind that this description applies to those Claude 3 and 3.5 models.